A bot that enters a Zoom meeting to record it, transcribe it or do AI work is built with two skills from the partner-built Zoom plugin for Claude, `meeting-sdk/linux` plus `zoom-rest-api`. Adding `zoom-webhooks` is optional. The plugin's `zoom-general` skill, in the anthropics/knowledge-work-plugins repository, gives this combination under the use case Meeting Bots, which links to the file `use-cases/meeting-bots.md`.